**Q: My notes say an uploaded file goes into a Claude message as a content block of type `file`. Still correct?**

No. The Messages API accepts a Files API `file_id` in three content block types: `document`, `image` and `container_upload`. Your notes may have picked up the `"type": "file"` that sits one level down, inside the `source` object of a document or image block:

```json
{
  "type": "image",
  "source": {
    "type": "file",
    "file_id": "file_011CPMxVD3fHLUhvTqtsQA5w"
  }
}
```

Choose `document` for PDFs and plain text, `image` for images, and `container_upload` to send a file to the code execution tool. One condition applies to all three: the reference works only when the request's model supports that file's type.